**Q: I've been told that the table from the corporate-legal `/tabular-review` skill carries a privilege warning at the top. Is that so?**

Yes. The skill, in the anthropics/claude-for-legal repository, has Claude prepend the work-product header from `## Outputs` in the plugin config as a top row, with this distribution note alongside it:

> This review is derived from source documents that may be privileged, confidential, or both. It inherits the sources' privilege and confidentiality status — distribution beyond the privilege circle can waive privilege. Store with the matter's privileged files and make distribution decisions deliberately.

In other words, the table takes on whatever privileged or confidential status the reviewed documents have, and sharing it outside the privilege circle can waive that protection.